Deciding which external tools to approve automatically had become fragile for Kwame. His agent, built on the TypeScript Claude Agent SDK, connects to several MCP (Model Context Protocol) servers, and his approval code guessed at trust by matching tool names.

Version 0.3.274 of the SDK let hosts look at the server behind a tool instead. It added `mcpServer: {name, source}` to the options passed to `canUseTool`, the host's permission callback. It also added `mcp_server` to tool hook inputs and `source` to MCP server status rows. These fields were added so that hosts can key trust on `source === "sdk"`.

In his permission callback, Kwame now tests the `mcpServer` value from the options:

```ts
mcpServer.source === "sdk"
```

He approves calls that pass this test and sends the rest to a person for review.